Setting up a fresh laptop, a platform engineer named Mei wonders which JavaScript runtime she needs in order to work on a GitHub Action, and whether the tool she develops with is the same one that runs the action. She also wants to know how demanding the type checking will be.

For the Claude Code base action in anthropics/claude-code-action, which runs Claude Code within GitHub workflows, one runtime covers both cases. The action uses the Bun runtime for development and for execution. Its TypeScript configuration is strict and includes Bun-specific settings.

The project's commands reflect this choice, since they are Bun commands. Mei installs dependencies and then runs the build and type check like this:

```
bun install
bun run typecheck
```

Tests also go through Bun, with `bun test`.